Each time a translation agency hires a linguist, someone adds the newcomer to the company's Claude organization by hand and later copies usage numbers into a spreadsheet. Wen, the agency's developer, wants to script both chores and plans to reuse the credential that already sends documents to Claude for translation.

Claude Platform separates these jobs. Calling Claude, for example sending a message, uses CLI sign-in, Workload Identity Federation, App Attest, or a Developer API key. Managing an organization, such as inviting members or reading usage, is handled with Admin API keys and tokens instead. An Admin API key works with the APIs that manage and report on an organization, such as the Admin API.

Wen's onboarding script therefore needs an admin credential, while the translation service keeps its own. The swap fails in the other direction too, because an Admin API key can't call Claude.